**FINNY connector**

FINNY is a growth and prospecting platform with a connector in Claude for Financial Advisors, Anthropic's suite of connectors and workflow skills for advisors. The connector links Claude to an advisor's campaign results by channel and sequence step. It also lets advisors enrich prospect lists from their CRM or upload new lists directly in Claude.